**Append-only updates in Claude API conversations**

Append-only updating is the way to change tools, instructions, or other context in a Claude API conversation while Claude keeps its earlier thinking. Everything already sent stays as it was, the update goes at the end of the conversation, and later requests keep it in that position. The approach matters on models with preserved thinking, such as Claude Opus 5.6 and Claude Haiku 5.5. On those models, a change to the system prompt, the tools, or an earlier message can make the thinking after it invalid. The request then fails the prefix check and can get a 400 error.